**Q: Is the beta `MessageCreateParams` just the newer version that replaces the old one? I was about to swap it in everywhere in our Claude C# project.**

Don't swap it everywhere. In the Anthropic C# SDK the name `MessageCreateParams` is defined twice, and each definition belongs to its own client path. The one in `Anthropic.Models.Messages` is for calls through `client.Messages.*`, and the one in `Anthropic.Models.Beta.Messages` is for calls through `client.Beta.Messages.*`. The correct choice is always the one matching the path that receives the object.

If your project has both kinds of call, C# aliases keep the two apart:

```csharp
using StableParams = Anthropic.Models.Messages.MessageCreateParams;
using BetaParams = Anthropic.Models.Beta.Messages.MessageCreateParams;
```

Leave your `client.Messages.*` calls on the first type and use the second only at beta call sites.